**How to request a unit economics analysis with Anthropic's private-equity plugin**

This guide covers the `unit-economics` slash command in the private-equity vertical plugin of Claude for Financial Services, Anthropic's `anthropics/financial-services` repository on GitHub.

1. **Check that the command fits the job.** Its description reads "Analyze unit economics (ARR cohorts, LTV/CAC, retention)". ARR means annual recurring revenue, LTV means customer lifetime value, and CAC means customer acquisition cost. To read the definition yourself, open `plugins/vertical-plugins/private-equity/commands/unit-economics.md`.

2. **Decide what to pass as the argument.** The argument hint is "[company name or path to data]", which leaves three ways to start:
   - Give a company name, and the command tells Claude to use that company.
   - Give a path to data, and the command tells Claude to use that file.
   - Give nothing, and the command tells Claude to ask you for the target and the available data, so have both answers ready.

3. **Know what the command asks for.** It instructs Claude to load the `unit-economics` skill and to analyze four things: revenue quality, net retention, ARR cohorts and customer economics.

4. **Verify the result.** According to the repository's README, you are responsible for verifying outputs and for compliance with the laws and regulations that apply to your firm. The README also says that the repository's agents draft analyst work product for review by a qualified professional and do not make investment recommendations, and that nothing in the repository is investment, legal, tax or accounting advice.